Every 15 to 60 minutes is the expected pace of new data for a frequently viewed Home Screen widget made by Claude, and the wait can be longer at some times of day, such as at night. The timing is set by iOS. It governs custom widgets on iPhone and iPad, which Claude for iOS offers in beta to Pro, Max, and Ultra subscribers.